Sonatype Guide, the Claude Code plugin for dependency security analysis, works by connecting to an MCP server that Sonatype hosts. Through that hosted server the plugin has access to Sonatype's component database, which the plugin's Claude marketplace listing calls "comprehensive". The components in question are open-source software components.